**Q: I'm following the Windows screen share capture example in the partner-built Zoom plugin (Anthropic's knowledge-work-plugins repository). What has to be set up before I can grab any frames?**

The Zoom Meeting SDK example starts with `initializeShareCapture(IMeetingService* meetingService)`. It asks the meeting service for two controllers: an `IMeetingShareController` from `GetMeetingShareController()` and an `IMeetingRecordingController` from `GetMeetingRecordingController()`. If either comes back null, it prints an error and returns. Otherwise it creates a `ZoomSDKShareRendererDelegate`, the example's class that receives the share frames.

```cpp
g_shareController = meetingService->GetMeetingShareController();
g_recordController = meetingService->GetMeetingRecordingController();

if (!g_shareController || !g_recordController) {
    std::cerr << "Failed to get controllers" << std::endl;
    return;
}

g_shareDelegate = new ZoomSDKShareRendererDelegate();
```

The `g_` names are global pointers that begin as `nullptr`.